CLI sign-in, performed with `ant auth login`, is the authentication method recommended for local development with Claude Managed Agents (beta) on the Claude API. Install the `ant` command-line tool first, then run:

```bash
ant auth login
```

The recommendation is tied to local development. When the code executes in CI, or on a server that has an identity provider, Workload Identity Federation should be set up in place of the CLI sign-in.